**Nulab's Backlog**

Backlog is a platform from Nulab that covers project management, issue tracking and Git/SVN, the last referring to two version-control systems. The Claude marketplace listing for Backlog MCP Server, a plugin that connects Claude to Backlog, describes it as "a project management, issue tracking, and Git/SVN platform used by teams worldwide." The statement about worldwide use is that listing's own claim.